`/client-comms-log`, the client communications skill in the legal-clinic plugin of Anthropic's claude-for-legal repository, does not auto-log from outside systems. The student supplies an entry after each contact, and the skill formats and appends it. The skill's documentation says that if a clinic uses a case management system such as Clio, an integration could pull call logs and emails automatically. It describes that as "a future add; not v1."